The message-level `created_at` field records a commit timestamp in transcripts from the Compliance API's remote session messages endpoint (Claude Enterprise only). It is not a dependable sort key. Two consecutive messages can carry an identical value, and a later message can carry a slightly earlier one than the message before it. Keep the messages in the sequence that `GET /v1/compliance/apps/sessions/remote/{session_id}/messages` returned them, and do not re-sort by this field.